**The initial Claude request in an MCP flow**

The initial Claude request, in an application that uses the Model Context Protocol (MCP), contains the user's question plus the available tools. Your server can only build it after collecting the tools. When the user submits a question, your server first asks the MCP client for the tool list. The client sends a `ListToolsRequest` to the MCP server and receives a `ListToolsResult` with all available tools. Your server then sends the question and the tools to Claude.